# Showing a screenshot in a plugin's README

Aisha, a designer, wants people browsing the Claude plugin directory to see what her color-palette plugin produces. She put a screenshot in the plugin folder, and her README mentions its path in backticks so readers can go and find it. One of her scripts also refers to a font file she bundled.

Both choices cause the developer portal's validation to hold the plugin for a reviewer. To show a bundled image in the README, Aisha should use Markdown image syntax, written directly in the README's text:

```markdown
![Sample palette](images/palette.png)
```

The paths of bundled images or fonts shouldn't appear in backticks or in a code block, and commands, hooks and scripts shouldn't refer to those files. This finding has no title in the validation report, which states the rule in words instead.